A florist hands over an ad spreadsheet in which spend figures carry currency signs and commas, and asks what the campaign brought in. Nothing in the file records sales or sign-ups.

Two rules from the ad-manager skill in Anthropic's Small Business plugin apply. First, currency symbols and thousands separators in CSV exports arrive as text, so Claude must strip them before doing arithmetic.

Second, when a needed column is absent, Claude should name it. The skill gives this wording: "This export has spend and clicks but no conversion column, so I can tell you what traffic cost and nothing about what it produced." Claude then offers the export setting that would include the missing column, so the florist can download a fuller file.